# How to audit what Claude Code has remembered

Claude Code's auto memory consists of notes that Claude saves on its own. You know that it is active when the session shows lines such as "Saved 2 memories" (Claude updated its notes) or "Recalled 2 memories" (Claude read them). To review those notes:

1. **Run `/memory` in a session.** The command lists CLAUDE.md, CLAUDE.local.md and other memory file locations at both user and project scope, and it lets you open what Claude saved. User and project CLAUDE.md entries appear even when the file doesn't exist yet, and selecting such an entry creates the file before opening it.
2. **Look for View memories.** If `/memory` offers **View memories**, choose it to see saved memories or delete them.
3. **Open a file.** Selecting a file launches your editor. A GUI editor such as VS Code shows it in a separate window and leaves the session usable. A terminal editor such as Vim holds the terminal until you quit.
4. **Check the age of each note.** When Claude writes a memory file that starts with YAML frontmatter, Claude Code adds a `modified` field with the write time in ISO 8601 format. Claude sees the same timestamp when it reads the memory back.
5. **Correct or remove what is wrong.** Auto memory files on your machine are plain markdown, so you can change or delete them whenever you like.

`/memory` also has a toggle for auto memory. In a background session, or in one started by another Claude Code session, the toggle can turn auto memory off but not back on; to re-enable it, run `claude` directly in your terminal and use the toggle there.